Zoho Books is a ledger of record in the `month-end-prep` skill of Anthropic's small-business plugin. Its register is a document register of invoices, expenses and purchase orders. It also provides bank balances with an uncategorised count, which the skill uses as the attention signal for flagging items. The skill notes that there are no report or bank-feed endpoints, so the profit and loss report (P&L) and the payout match come from exports. The mapping lives in `reference/zoho-books-reconcile.md`.